**Q: If an MCP server can answer my tool call with either a normal result or a task, how does my client tell which one it got, and what does a task contain?**

SEP-2663, the Model Context Protocol (MCP) Tasks Extension proposal created on 2026-04-27, adds a discriminator for exactly this case. A discriminator is a field that marks which kind of result a polymorphic response holds, and here it is `resultType: "task"`. The proposal also introduces a `Task` shape that carries three kinds of information: the task's status, any in-progress server-to-client requests, and the final result or error. Your client checks the discriminator, then polls for the outcome. Since SEP-2663 preserves the design as accepted, verify the fields in the current MCP specification.